**Before I add Desktop Commander to Claude, let me check something: it has tools for stopping processes as well as starting them, correct?**

Correct. Desktop Commander is a Claude marketplace extension that combines local filesystem access with full terminal control, and its tool list includes `force_terminate` and `kill_process` as well as `start_process`. The complete group of process and session tools has seven entries:

```
start_process
read_process_output
interact_with_process
force_terminate
list_sessions
list_processes
kill_process
```

Judging by the names, `read_process_output` and `interact_with_process` concern working with a process, and `list_sessions` and `list_processes` concern listing sessions and processes. The Desktop Commander listing also names handling processes as part of one of its main uses, managing development environments.